Halfway through auditing a manufacturer's 40 supplier catalogs, a coordinator agent can no longer spin up helpers. The developer is puzzled, because most of the earlier helpers finished their work and are doing nothing.

Idle helpers still occupy places. A self-hosted Claude Managed Agents server limits the subagent threads that one session holds at once with `limits.max_live_subagent_threads`, whose default is `25`. A thread is counted until it is archived or terminated, whether or not it is working, and a session at the limit can't start another subagent.

There are two ways forward. Finished threads can be archived or terminated so that they stop counting. Alternatively, the operator can raise the setting, which accepts `1` to `4000`, in the YAML settings file and restart the server. Its environment variable is `CMA_LIMITS__MAX_LIVE_SUBAGENT_THREADS`.